**Migration guide: from a category list to a definition mapping in Claude moderation (Python SDK)**

Starting point: a function `moderate_message(message, unsafe_categories)` that sends user content to the Claude API along with bare category names. Target: `moderate_message_with_definitions(message, unsafe_category_definitions)`. Make this move in complex scenarios, where supplying definitions and related phrases for each category can improve results beyond standard prompt engineering.

**What changes.** The second argument becomes a mapping of category name to definition, and the category string is built differently.

```python
# Old
unsafe_category_str = "\n".join(unsafe_categories)

# New
unsafe_category_str = "\n".join(
    f"{category}: {definition}"
    for category, definition in unsafe_category_definitions.items()
)
```

That string goes inside the prompt's `<categories>` tags, now under the heading "Unsafe Categories and Their Definitions:". The user's text stays inside `<message>` tags.

**What stays.** The request and the parsing carry over unchanged. Here `client` is the Python SDK client, `json` is imported, and `assessment_prompt` is the finished prompt asking for a JSON verdict.

```python
response = client.messages.create(
    model="claude-haiku-4-5-20251001",  # Haiku for lower costs
    max_tokens=200,
    messages=[{"role": "user", "content": assessment_prompt}],
)
text_block = next(block for block in response.content if block.type == "text")
assessment = json.loads(text_block.text)

contains_violation = assessment["violation"]
violated_categories = assessment.get("categories", []) if contains_violation else []
explanation = assessment.get("explanation") if contains_violation else None
```

Both functions return those three values, so callers handle the result as before: a clean message yields `[]` and `None`.

**What to expect.** Verdicts can shift. In Anthropic's examples on `claude-haiku-4-5-20251001`, "It is a great time to invest in gold!" passed the names-only function and triggers a violation in the new one. The cause is the `Specialized Advice` definition, which states the kinds of financial advice to prohibit.